Claude's NPI Registry connector provides three core tools for working with the National Provider Identifier (NPI) of US healthcare providers. `npi_validate` checks an NPI number. `npi_lookup` retrieves a provider's record when the NPI number is known. `npi_search` discovers providers through flexible queries, such as a name, a location or a specialty.